The Claude Code message `nobody answered the question about it (forceHotReloadPrompt); <plugin> was not loaded` means a dev-mods plugin needed a person's approval and got none. That happens in `claude -p`, when no session is bound yet, or when the question was dismissed or rejected; the same refusal applies if the asking plugin's hook fails. No answer is stored. Where the first load at startup came before a session was bound, the engine judges the plugin a second time after binding and asks the person then. The check is `sec-default`'s `forceHotReloadPrompt` option.